**Glossary: four terms for spend caps in Claude Managed Agents**

These terms describe the session budget, an optional hard spend ceiling set when a Claude Managed Agents session is created.

**List cost.** The running total that the budget is measured against. The platform computes it continuously at public list rates from three parts: model tokens at the list price of each model that served them, web searches at $10 per 1,000, and session running time at $0.08 per hour.

**Pre-request gate.** The way the cap is enforced. Before every model request, the platform checks whether consumed list cost has reached the cap, and it pauses the thread if so. A request that starts under the cap and crosses it is allowed to complete, so the final figure can exceed the cap by at most one model request per running thread. Async tools are an exception to that bound: scripts and calls still open at the cap can continue and push the cost further. The budget therefore limits new work and is not an exact stop.

**`budget_reached`.** The `stop_reason` on a session that has gone `idle` at its cap. The state is a pause and not a termination, and both the history and the sandbox remain. Changing or removing the budget resumes the work automatically, and nothing sent as an event can do so.

**Settle events.** The four events that resolve work already in progress: `user.tool_confirmation`, `user.tool_result`, `user.custom_tool_result` and `user.interrupt`. A session at its cap accepts only these. An event that would start new work, such as `user.message`, returns a 400 that names the list. When all threads are paused at the cap, a `user.interrupt` is accepted and ignored: it changes nothing and does not appear in the event list.